One Claude model can return 429 errors for some of an organization's requests while its standard rate limits still have room. This happens when the failing requests carry `speed: "fast"` and have exceeded a rate limit of their own, in which case the 429 includes a `retry-after` header. Growth in that traffic is also capped by ramp limits kept apart from the model's standard-speed ramp limits. The separate rate limits exist on the Claude API for every model that offers the feature, which is fast mode.